The morning after Sam tightened Claude Code policy, package installs in sandboxed commands failed everywhere, while unapproved tool servers kept connecting. He had turned on the locks and listed nothing beside them.

Claude Code's `allowManaged*Only` locks need the organization's allowlists next to them, and a missing list fails in opposite ways. Locking network domains with an empty managed domain list blocks all sandboxed outbound traffic. The MCP server lock blocks servers only when a managed source or the parent-supplied settings (those a host app passes at launch) include an `allowedMcpServers` list.

Sam adds both lists to his managed settings:

```json
{
  "allowManagedMcpServersOnly": true,
  "allowedMcpServers": [{ "serverUrl": "https://mcp.internal.example.com/*" }],
  "sandbox": {
    "network": {
      "allowManagedDomainsOnly": true,
      "allowedDomains": ["github.com", "*.npmjs.org"]
    }
  }
}
```

The listed domains are now allowed for sandboxed traffic, and the MCP lock has a list to enforce.